How can you tell that the migration is finished? For a `limited` cloud sandbox in Claude Managed Agents (beta), two conditions must hold: no other organization's API key is left, and no sandbox code still makes a Claude API call from your list of calls to move. To get there, clear other organizations' API keys out of every location you inventoried, vault credentials and agent prompts as well as deployments, repositories and files. Verification is a rerun of the original credential search.